Before implementing a call to the Zoom Video Management API, such as `createChannel` or `ListPlaylists`, a developer should look up its exact scopes on that operation's page in the Zoom API Hub. The reason is that scope names are set operation by operation and are often granular. This advice comes from the notes of `video-management.md`, the Video Management reference in the Zoom plugin for Claude.